**Where does the `name` in `char_begin` come from?**

By default it is whatever the dropped folder is called. `char_begin` is the command the Claude desktop app sends to open a Hardware Buddy folder push, the transfer that starts when a folder is dropped on the Hardware Buddy window:

```json
{"cmd":"char_begin","name":"bufo","total":184320}
```

There is one exception. If the folder contains a `manifest.json` that has a `"name"` field, that value wins over the folder name. In the message above, `bufo` is therefore either the folder's name or the `"name"` value from a `manifest.json` inside it.